**Version and beta values sent when fetching a memory version on Bedrock**

The values `2026-10-21` and `managed-agents-2026-04-01` appear in the example request for fetching a memory version, meaning one recorded change to a memory, through the beta Claude API on Amazon Bedrock. The date `2026-10-21` travels in a string header named `anthropic-version`. The identifier `managed-agents-2026-04-01` travels in `anthropic-beta`, a header typed as an array of `AnthropicBeta`. The Retrieve a Memory Version endpoint marks both headers as optional. In HTTP form they read:

```
anthropic-version: 2026-10-21
anthropic-beta: managed-agents-2026-04-01
```